Agent, session, environment and deployment requests from a `limited` cloud sandbox in Claude Managed Agents (beta) depend on the operation and the key. With the session's organization's key, code can read and archive all four resources and can delete sessions and environments, but creating or updating any of them returns 400. With another organization's key, those creates and updates return 400 or 403, and other requests for these resources, reads included, return 403. These errors reach sandboxes in stages from December 14, 2026.